**Scope of SEP-2575**

SEP-2575, the Model Context Protocol (MCP) proposal "Make MCP Stateless" created 2025-06-18, has a deliberately limited scope. It removes the initialization handshake and supplies stateless alternatives for three things: version negotiation, discovery and capabilities. It does not define session management. Both transport-level and application-level session management are handled separately, in SEP-2322 and SEP-2567. SEP-2575 has Final status and is kept as a historical record of the accepted design, while the current MCP specification remains the authoritative statement of requirements.